**Q: File transfer works with any app I've connected to Claude, right?**

No, not with every one. Claude's connector file transfers, which let you ask Claude to send a file to a connected app or save a file the app offers, work with directory connectors whose developers have added file support. Two conditions are packed into that description. The connector is a directory connector, and its developer has done the work to support files. Having an app connected to Claude is therefore not enough by itself. If the developer of a directory connector has not added file support, that connector falls outside what the feature covers.